Before a tidy-up, an IT coordinator wants to email whoever set up each busy Claude project, and her hand-kept list of creators is out of date.

Get Project Usage, the beta Claude API endpoint `GET /v1/organizations/analytics/projects` (Claude Enterprise plan, `read:analytics` key scope, new projects experience), includes this in each row. `created_at` is the project's creation timestamp in RFC 3339 format, and `created_by` describes the user who created it:

```json
"created_by": {
  "email_address": "email_address",
  "type": "user_actor",
  "user_id": "user_id"
}
```

The `type` is always `user_actor`, and `user_id` is a tagged identifier in the form `user_...`. Her mailing script needs a null check on both fields. `created_at` is null if no creation was recorded, and `created_by` is null in that case and also when the creator's account no longer exists.